`smb-onboard` is the setup skill of Claude's Small Business plugin, which requires a Pro, Max, Ultra, Team or Enterprise plan. It asks about the business, helps connect the business's tools and saves that context so every other skill in the plugin knows it. A skill here means a set of instructions for a specific task. The skill works with all connectors.